Six steps carry a support ticket from raw text to a finished assessment in Anthropic's customer-support plugin. The issue is first parsed, then given a category and priority. A search for duplicates and known issues comes before the routing decision, and only after routing is settled is the triage output written. Last comes an offer of next steps. This sequence is the workflow laid out by the plugin's ticket-triage skill.